**Reading replies when CI and the runners share no filesystem**

A CI job can't read a file written on a runner it has no common filesystem with, which is the situation when test runners live in, for example, a persistent Kubernetes fleet. Claude's replies then travel over HTTP: the test driver listens on an endpoint, and the runner POSTs each turn's final message to it. The piece that changes is the capture Stop hook, the Claude Code hook that fires when Claude finishes a turn, whose file write becomes that POST. This setup is for testing self-hosted environments, a Team and Enterprise public beta.